Two brothers run the ordering system for a fleet of food trucks. One already made a tunnel in the Claude Console last week. The other is now provisioning the VM and wants the host to use that tunnel instead of getting a fresh one.

With programmatic access to MCP tunnels on Claude Platform (research preview), the `TUNNEL_ID` environment variable decides this. When it is unset, the setup component creates a tunnel. When it holds the ID of an existing Console-created tunnel, the setup component attaches to that one. He exports it with the other identifiers:

```bash
export TUNNEL_ID=tnl_...
export ANTHROPIC_FEDERATION_RULE_ID=fdrl_...
export ANTHROPIC_ORGANIZATION_ID=00000000-0000-0000-0000-000000000000
```

After setting `ANTHROPIC_IDENTITY_TOKEN` to an OIDC JWT from the host's identity provider, he runs `docker compose run --rm setup`. Automatic creation belongs to programmatic access only; manual provisioning always starts from a Console-created tunnel.